**The `broker` sign-in flow and Claude Code**

`broker` is a possible value of **Workforce Identity sign-in flow** and **Entra ID sign-in flow** in the Enterprise Admin Console. When either field has it, Claude Code 2.1.345 and later signs developers in only after an admin allows browser sign-in in place of the broker. Allowing it is optional, and it requires a redirect URI that ends in `/gateway-sign-in/callback`. As long as browser sign-in isn't allowed, each developer needs their own Google Cloud or Azure credentials, as on earlier versions of Claude Code.